**`stop_reason.event_ids` and calls approved before a disconnect**

`stop_reason.event_ids`, read from the newest `session.status_idle` event, lists the calls that a paused Claude Managed Agents session is waiting on when your client reconnects. With async tools, a waiting call might not be in that list. A listed custom tool call that you approved earlier still has `evaluated_permission` set to `ask`. Search the session's events for your `user.tool_confirmation`, and if it is there, send only the call's `user.custom_tool_result`.